**New to Claude Code plugins. How can I tell what a plugin will add, and how much context it uses, before I install it?**

Look at it in `/plugin` first. Three releases in May 2026 added pre-install information there:

- Version 2.1.143 (May 15, 2026) put projected context cost in the marketplace browse pane, shown as per-turn and per-invocation token estimates.
- Version 2.1.144 (May 19, 2026) made the browse and discover panes display when a plugin was last updated.
- Version 2.1.145 (May 19, 2026) made the Discover and Browse screens list a plugin's commands, agents, skills, hooks and MCP/LSP servers before installation.

The context figures are estimates. To see all three kinds of information, you need Claude Code 2.1.145 or later, which `claude --version` will confirm.